**Briefing for users: what to expect and what to review in the research step**

*Subject:* Anthropic's clinical-trial-protocol skill, healthcare plugin, anthropics/healthcare repository. The skill is aimed at clinical researchers, regulatory affairs professionals and protocol writers.

*While research runs.* Database queries and document reviews should appear as they happen, since the skill instructs Claude always to report status in real time. It also instructs Claude to be thorough, on the grounds that the quality of the protocol depends on good research.

*When research ends.* Claude displays a concise summary as an artifact. The summary has four parts: steps taken and key findings, the regulatory pathway determination, clinical trial search results, and next steps for protocol development. Claude then stops and asks, "Would you like me to proceed with the research step?" The skill moves on to its Step 2 only if the user confirms.

*The standard for any intervention.* The skill's general quality checks can be read as seven questions:

1. Were at least 3-5 similar trials identified?
2. Are the study designs appropriate for this type of intervention?
3. Are the primary endpoint recommendations clear?
4. Are sample size considerations provided?
5. Is the FDA guidance relevant to the intervention or indication?
6. Are the duration recommendations realistic?
7. Are the population criteria specific enough?

*An added point for drugs and biologics.* The reference drug for an ANDA or a 505(b)(2) application should come from the Orange Book, and the reference for a BLA from the Purple Book. The skill treats both books as essential.

*Limits.* Protocols from the skill are preliminary and do not constitute official FDA or IRB determination or approval.